**Test asserting non-empty reasoning fails on Fable 5.1. SDK bug?**

*Our integration test checks `block.thinking.length > 0`. On Fable 5.1 the string is `""`. Should I report it?*

There is nothing to report, because an empty string is the expected result. The Claude API's `thinking` object has a `display` setting that governs whether thinking text is returned. Its default is omitted on Fable 5/5.1/5.2, Mythos 5/5.1/5.2, Opus 4.7+ and Sonnet 5+, which leaves `block.thinking` empty.

Thinking text on those models is opt-in. Put `display: "summarized"` inside the `thinking` object of your TypeScript `client.messages.create` call:

```typescript
thinking: { type: "adaptive", display: "summarized" },
```

Either add that line to the request under test, or drop the assertion if your application never uses the reasoning text.